**Q: I just edited what our bootstrap server returns. When do running copies of Claude Desktop notice?**

A running app re-checks the bootstrap server, your HTTPS endpoint for per-user configuration, in the background. One changed response isn't enough. The change takes effect when a re-check returns changed values and a second check about 30 seconds later returns the same values.

What happens next depends on the setting and, in many cases, on the Claude Desktop version:

- **Without a restart:** a few settings, such as the banner or the display name.
- **At once, and with a restart:** the change starts to apply early, but the app still asks for a restart.
- **After a restart:** every other setting, including inference credentials.

`configRecheckIntervalMinutes` sets how often running apps check for a new response.